Your back end holds a JWT signed with your company's keys, and Anthropic needs a basis for accepting it. In Claude Platform OAuth (beta), that basis is a registration: your organization tells Anthropic about the identity provider, meaning your own service that signs those tokens. The Claude Console feature for making this registration is called Workload Identity Federation.